A candle maker's bestseller keeps running out before she notices, and she has an idea for a short-video ad that she never finds time to launch. Two partner statements in Anthropic's announcement of new Claude for Small Business workflows and integrations speak to these problems.

The statement about Shopify says merchants can "see live sales and inventory, get a reorder drafted before a bestseller sells out, and turn the product catalog into next week's campaign." By that account, she runs her store in the place where she already plans the week.

The statement about TikTok says that with TikTok business tools integrated into Claude for Small Business, an owner can go from an idea to a live TikTok campaign in one conversation, understand what the campaign returned, and know where and how to lean in next. Both descriptions are the partners' own claims.